A freelance developer has a client who wants live meeting speech and audio piped into a small web service by the end of the week. She uses Claude with the partner-built Zoom plugin from the anthropics/knowledge-work-plugins GitHub repository and wants the shortest route to receiving media.

The plugin's RTMS skill includes an SDK Quickstart, and it presents the official `@zoom/rtms` SDK as the fastest way to receive Zoom RTMS media. RTMS media in its examples includes audio, video, transcripts, chat messages and screen share. The speed comes from what the SDK does itself: it starts the webhook server automatically and handles all WebSocket complexity. Her work is to install the package, register callbacks and join the stream.

```bash
npm install @zoom/rtms express
```

The quickstart file is at `partner-built/zoom-plugin/skills/rtms/examples/sdk-quickstart.md`.